# How to show participants who are already in a Zoom Video SDK for Web session

An app can enter a Zoom Video SDK session after other people have joined and turned on their cameras. The "Singleton Hierarchy: Navigation Guide", a Video SDK for Web guide in the partner-built Zoom plugin of Anthropic's knowledge-work-plugins repository, covers this mid-session join with a practical rule: once the join is complete, the app should render the participants who are already there.

In the steps below, `client` is the `VideoClient` returned by `ZoomVideo.createClient()`, `stream` is the media stream obtained from `client.getMediaStream()` after joining, and `container` is the page element that holds the videos.

1. Fetch the full participant list with `client.getAllUser()`.
2. Read your own ID from `client.getCurrentUserInfo().userId`.
3. Loop over the list and keep only users who pass `user.bVideoOn && user.userId !== currentUserId`. This test skips anyone whose camera is off, and it skips the current user.
4. For each remaining user, await `stream.attachVideo(user.userId, VideoQuality.Video_360P)`. The call returns an element.
5. Add that element to the page with `container.appendChild(element)`.

The guide's code for these steps is:

```javascript
// After joining, render existing participants
const users = client.getAllUser();
const currentUserId = client.getCurrentUserInfo().userId;

for (const user of users) {
  if (user.bVideoOn && user.userId !== currentUserId) {
    const element = await stream.attachVideo(user.userId, VideoQuality.Video_360P);
    container.appendChild(element);
  }
}
```

Displaying a participant takes two statements inside the loop. The first asks the stream for the video element at the `Video_360P` quality, and the second places the returned element in the container.